# Code review: a Claude Code plugin and its mod

A reviewer left these comments on a pull request for a plugin that bundles skills and a local MCP server, along with a mod, an extension that hooks into Claude Code events. The comments rely on changes made in Claude Code 2.1.304 (October 19, 2026).

**On the `tool.check` hook.** The hook keeps its own list of tools that it considers harmless. Version 2.1.304 added a flag to the event, set when the call is read-only, so please read that instead:

```js
e.isReadOnly
```

**On the deploy prompt.** The description says a human must approve deploys. Add this to the `tool.check` answer:

```js
decider: "person"
```

Approval can then come only from the permission dialog or from a host's callback. Note the consequence: in a run where nobody can be asked, the ask is refused with the mod's reason, so write a reason that explains itself.

**On the generated skill hooks.** The generator emits hooks for every skill. Since 2.1.304, the skills of a single source, meaning a repo, your own folder or a plugin, can register no more than 1,024 hooks and 16,384 matcher characters in a session. Please total both numbers across the whole plugin.

**On the stdio MCP server.** When this plugin is synced from claude.ai into a cloud session, the first turn of a new conversation no longer waits for its local (stdio) servers. If the first turn needs this server, it has to set:

```
alwaysLoad: true
```